An account executive needs one product walkthrough for two occasions. On Tuesday he will present it himself over a call. Afterward, the buyer's colleagues who missed the meeting will want to look at it when he is not there to narrate.

Reprise, a Claude marketplace plugin for building product tours and live sales demos, describes both uses. Its listing says: "Use your demos live on a call or share externally with an AI-powered avatar tour guide." Going by that description, he can run the interactive demo during the call, then share it outside his company with the avatar acting as tour guide for the people who were absent. The listing says the demos themselves are created by injecting demo data and capturing screens.